The idle limit in self-hosted Claude Managed Agents is how long a session can sit idle before idle cleanup deletes its `/workspace` files. It also sets a waiting period after a database restore. Count from the moment of the restore, and keep idle cleanup off until your usual limit, for example 7 days, has gone by. A deployment on release 0.17.x or earlier keeps cleanup off even after that, until it is upgraded again.